# On-call handover: the export job and its 401s

To whoever takes the next shift: our export job calls the Claude Compliance API, and a 401 with type `authentication_error` means its key did not authenticate. Retrying will not help. Read the message and act as follows.

**`API key has been deactivated.`** This text does not say whether someone disabled the key or deleted it, because the API returns it in both cases. Find out which happened. A deleted key cannot be restored and has to be replaced. A disabled key can be turned back on, and the place depends on the kind of key:

- A Compliance Access Key (`sk-ant-api01-...`) is re-enabled in claude.ai, under **Organization settings** > **API** (`claude.ai/admin-settings/api-access`).
- A Console Admin API key (`sk-ant-admin01-...`) is re-enabled on the Admin keys page of the Claude Console (`platform.claude.com/keys/admin-keys`).
- If the parent organization is enrolled in Centralized Management and the key works across all organizations, a parent organization owner re-enables it at `admin.claude.com/api-keys`.

**`API key is invalid.`** The value that went out with the request matches no usable key. One way this happens is that the secret was cut short or changed when it was stored. Put the value the job sends next to the secret saved at creation time and look for a difference.

**`API key has expired.`** Expect this only when the job uses a Console Admin API key whose expiration date has passed. Compliance Access Keys are created with no expiration date. The fix is a new key.

The message strings might be reworded over time, so use them for diagnosis and keep automated matching on the status code and `error.type`. If you escalate to support, include the value of the `request-id` response header.